**Glossary: Files API terms for Managed Agents developers**

**Session resource.** A file uploaded to the Claude Files API and mounted in a Managed Agents session's sandbox. It appears under `/mnt/session/uploads` and is read-only.

**`/mnt/session/outputs/`.** The sandbox directory for results. Whatever the agent writes there can be downloaded with the Files API.

**`downloadable`.** A metadata field on each file. It is `false` for anything a developer uploads, and a download attempt on such a file ends in a 400 "not downloadable" error. Files made by skills or the code execution tool can be downloaded, as can an agent's files in the outputs directory. In Python, a download looks like this:

```python
file_content = client.files.download(file_id)

file_content.write_to_file("downloaded_file.txt")
```

**`scope_id`.** A Files API list parameter that limits the results to one session's files. It takes effect under a Managed Agents beta header, so SDK code reaches it through the beta namespace with that beta supplied.

**Beta namespace.** The part of each Anthropic SDK that exposes Files features still in beta. Its name and the place where betas go depend on the language:

- Python, TypeScript and Ruby call `client.beta.files` and put betas in `betas`.
- C# and Go call `client.Beta.Files` and use the capitalized `Betas`.
- Java calls `client.beta().files()` and adds betas with `.addBeta()`.
- Rust also calls `client.beta().files()`, with `.add_beta()`.
- PHP calls `$client->beta->files`, whose classes are in `Anthropic\Beta`, and uses `betas`.